A backend engineer at a logistics firm wrote her own agent, started a session on her company's server, and watched it hang. The session stayed in `running`, and the container log showed one line and then nothing:

```
tool 'repl' not owned by this runner
```

She was using the self-hosted sandbox demos in the anthropics/claude-quickstarts repository, which run Managed Agents sessions on infrastructure you control. Their runbook traces this stall to an agent that isn't pinned to a specific toolset. The agent file shipped in a demo's `agents/` directory pins it, but a hand-made agent like hers may not. The fix is to pin the agent this way:

```
tools: [{type: agent_toolset_20260401}]
```

The log line alone is not proof of a fault. A pinned agent can still log the odd `repl` line and carry on, which is fine. The problem is the line followed by silence.